**My cleanup script has `ArchiveSession` on Claude Platform on AWS, and I was sure that would let it archive individual threads too. Did I pick the wrong permission?**

For threads, yes. `ArchiveSession` authorizes exactly one route, `POST /v1/sessions/{id}/archive`, which archives the session as a whole. Archiving a thread with `POST /v1/sessions/{id}/threads/{id}/archive` is a write to an existing session, so it needs `UpdateSession`.

The other session-level operations each have their own IAM action in the `aws-external-anthropic` namespace. If the script enumerates sessions with `GET /v1/sessions`, it needs `ListSessions`. Removing one with `DELETE /v1/sessions/{id}` takes `DeleteSession`, and starting a new one with `POST /v1/sessions` takes `CreateSession`.